# Reference card: Claude Opus 4.8, Claude Opus 5 and Claude Fable 5.2 side by side

| Trait | Claude Opus 4.8 and Claude Opus 5 | Claude Fable 5.2 |
|---|---|---|
| `thinking: {type: "disabled"}` | Accepted (on Claude Opus 5, at effort `high` or lower) | 400 error |
| Forced tool choice (`any`, `tool`) | Accepted | 400 error |
| `computer_20251124` tool | Accepted | 400 error, except on Amazon Bedrock |
| Text between tool calls | `text` blocks | `thinking` blocks |
| Legacy zero data retention (Legacy ZDR) | Available | Not available unless Anthropic expressly authorizes it |
| Input, USD per million tokens | $5 | $8 |
| Output, USD per million tokens | $25 | $40 |
| Prompt cache reads, USD per million tokens | $0.50 | $0.20 |

## Reading the card

The two Claude Opus models fill a single column, which explains the migration route. Messages API code on Claude Opus 4.8 or earlier works through the Claude Opus 5 steps, treating `claude-opus-4-8` as the ID to swap out. Further changes apply on top, and they override the Claude Opus 5 steps in any conflict. One example: Claude Opus 4.8 leaves thinking off when a request has no `thinking` field, whereas Claude Fable 5.2 thinks adaptively on that same request.

Two rows call for more than a parameter edit.

- **Retention row:** Claude Fable 5.2 requires 30-day data retention. An organization under Legacy ZDR starts here, ahead of all other work, by turning on 30-day retention for the workspace or confirming eligibility with its Anthropic account team.
- **Computer use row:** Outside Amazon Bedrock, the replacement is `computer_toolset_20260801`. Declaring it is half the job, since the agent loop must also be updated for the toolset.